**What is the Buffer listing in the Claude Marketplace? Do I have to hook up each social account to Claude separately?**

Buffer is a social media tool for planning, scheduling and analyzing posts, and it has a plugin listed in the Claude Marketplace at claude.com/marketplace/plugins/buffer. You don't connect Claude to each network one by one. You connect Buffer once, and after that Claude can work across every channel in your Buffer account. If your Buffer account holds an Instagram channel, a LinkedIn channel and a Threads channel, for example, the single connection covers all three. The listing's own summary line reads "Plan, schedule and analyze your social media posts."